**Who signs the token in my EKS pod for Claude federation, and who decides its audience?**

*I figured AWS STS did both.*

On the projected-token path, your cluster's OIDC issuer signs the JSON Web Token, and the `serviceAccountToken` projection in the Pod spec sets `aud` to `https://api.anthropic.com`. The payload for the Claude API exchange looks like this:

```json
{
  "iss": "https://oidc.eks.us-west-2.amazonaws.com/id/6FA42E7BFDE8549CB...",
  "sub": "system:serviceaccount:inference:inference-worker",
  "aud": ["https://api.anthropic.com"],
  "kubernetes.io": {
    "namespace": "inference",
    "serviceaccount": { "name": "inference-worker", "uid": "..." }
  },
  "exp": 1775524120,
  "iat": 1775523520,
  "jti": "..."
}
```

The subject names a Kubernetes service account in the pattern `system:serviceaccount:<namespace>:<service-account-name>`. The `kubernetes.io` claim repeats the namespace and adds the service account's `name` and `uid`. The remaining claims are `iss`, `exp`, `iat` and `jti`.